Claude Fable 5.2, tested before its release, was cheaper than Claude Fable 5.1 but scored lower at each effort level on DeepResearch Bench II, a rubric-graded research benchmark. Anthropic's comparison covers the 44 tasks that every setting answered and the judge fully graded.

| Effort | Cost versus Fable 5.1 | Score versus Fable 5.1 |
| --- | --- | --- |
| `low` | 61% less | 5.8 points lower |
| `medium` | 54% less | 7.0 points lower |
| `high` | 20% less | 4.7 points lower |